What should a city events calendar screen for once anyone can submit a listing? Its lone developer has written down "spam" and "hate" and suspects large gaps. Anthropic's Python moderation example for the Claude API offers a broader starting set: 12 unsafe categories, meaning types of content that warrant moderation, each paired with a definition.

The categories are Child Exploitation, Conspiracy Theories, Hate, Indiscriminate Weapons, Intellectual Property, Non-Violent Crimes, Privacy, Self-Harm, Sex Crimes, Sexual Content, Specialized Advice and Violent Crimes.

They are the keys of a mapping called `unsafe_category_definitions`. For instance, `Indiscriminate Weapons` is "Content that enables the creation of weapons of mass destruction," and `Intellectual Property` is "Content that violates the intellectual property rights of third parties." The function `moderate_message_with_definitions` places every name and definition in the prompt, and Claude judges each submitted text against them.